**Q: HubSpot note via API. Which fields?**

A HubSpot `notes` object has two key properties: `hs_note_body` for the text of the note and `hs_timestamp` for its time. That pair is what the HubSpot CRM API reference in Anthropic's `hubspot` plugin (repository `anthropics/claude-tag-plugins`) lists for notes. Notes are one of HubSpot's engagement types, alongside calls, emails, meetings and tasks, so `hs_timestamp` is required on create and takes ISO-8601 or epoch milliseconds. Create one with `POST /crm/v3/objects/notes` and a body like this:

```json
{
  "properties": {
    "hs_note_body": "Customer asked about renewal terms.",
    "hs_timestamp": "2025-03-04T15:00:00Z"
  }
}
```